A studio writing a C# backend for a role-playing game uses the Claude API to generate character dialogue. When a call fails, the logs say only "request failed", and the team can't tell a server problem from a malformed request.

The Claude API C# SDK has a typed exception for each case, and every name starts with `Anthropic`:

| Failure | Class |
|---|---|
| 400 | `AnthropicBadRequestException` |
| 401 | `AnthropicUnauthorizedException` |
| 403 | `AnthropicForbiddenException` |
| 404 | `AnthropicNotFoundException` |
| 422 | `AnthropicUnprocessableEntityException` |
| 429 | `AnthropicRateLimitException` |
| >=500 | `Anthropic5xxException` |
| network | `AnthropicIOException` |

`AnthropicApiException` is the base class. Catching `Anthropic5xxException` isolates the server-side failures, which are retryable, and catching `AnthropicBadRequestException` isolates malformed requests, which are not. The 403 class says "Forbidden", and the network class capitalizes both letters of "IO".